Video editors using a shot-list assistant often scrub through footage for six or seven minutes before asking their next question. The developer notices that the request after each break pays to store the long project brief again, so she has started sending a throwaway "still there?" message.

The Claude API has a cleaner pattern for this, the prompt cache keep-alive. The prompt cache holds the repeated opening part of a prompt (the prefix), and the 5-minute cache expires during a longer gap. A keep-alive request sends the unchanged prefix with `max_tokens: 0` every 4 minutes, counted from the start of the previous request.

In Anthropic's August 26, 2026 measurements on Claude Fable 5.1, every keep-alive request that was answered refreshed the cache, and its response reported no output tokens. Unanswered requests are the risk: the same tests lost some keep-alives to rate-limit refusals.